`UserPromptExpansion` is the Claude Code hook event that fires when a command typed by the user expands into a prompt. It runs before the expanded prompt reaches Claude, and a hook on this event can block the expansion. Hooks are user-defined handlers, such as shell commands or HTTP endpoints, that Claude Code executes automatically at specific points in its lifecycle.